The chat backend for a hotel concierge was written to expect nothing but answer text. After the team lets Claude reason before replying, other kinds of blocks show up in Claude API responses, and the developer must decide how to handle them.

These come from the thinking feature. A response can contain thinking blocks and redacted thinking blocks. The blocks involve summaries of the reasoning and signatures, they can be streamed, and they can be sent back to the API. The backend should therefore recognize both kinds.

Billing follows the full reasoning. Thinking tokens are charged as output tokens, while writing the summary is free. If a block from an earlier turn stays in the context, it counts as input at the length of the full thinking, not of its summary. A block that the API strips or drops isn't billed.